The `openTelemetry` client option can be omitted in the Anthropic TypeScript SDK once an OpenTelemetry tracer provider has been registered globally. A client created by a bare `new Anthropic()` then has its calls traced. The condition is order: the registration must run before the call.

```typescript
trace.setGlobalTracerProvider(provider);

const client = new Anthropic();
const message = await client.messages.create({
  model: "claude-opus-5-6",
  max_tokens: 1024,
  messages: [{ role: "user", content: "Hello, Claude" }],
});
```

`trace` comes from `@opentelemetry/api`, and `provider` is the application's tracer provider.